A birdwatching app identifies species from written sightings using the Claude API. Its developer asked a helper agent for prompt improvements and received a page of loose prose covering tone, length and regional range, with nothing she could apply and test.

The eval hill-climbing loop (analyze, apply, run, record) gives its analyzer subagent, spawned with the Claude Code Task tool, a narrower request. The analyzer names the single behavior that most often costs the target metric, then proposes one concrete change to the artifact being tuned, written as a unified diff. The diff may touch several places, but every hunk must serve that one behavior. If the behavior is ignoring the sighting's location, hunks that edit the instructions and the worked example both qualify. A hunk that shortens the greeting does not belong in this round's patch.